**Timeline of a session with the ElevenLabs and Claude WebSocket voice assistant**

This sequence follows a conversation with the script in the ElevenLabs <> Claude cookbook, found in Anthropic's `claude-cookbooks` repository.

**Launch.** The assistant starts from the command line:

```bash
python stream_voice_assistant_websocket.py
```

**Recording.** The user presses Enter to begin recording and speaks a question into the microphone. The script records in real time with sounddevice. A second press of Enter stops the recording.

**The reply begins.** The assistant responds with natural speech, using WebSocket-based streaming for minimal latency. Audio arrives as MP3, which the ElevenLabs free tier requires. This is the first point at which a brief pop or click typically occurs, because the first chunk may be too small for FFmpeg to decode.

**Mid-reply.** A custom audio queue provides seamless playback. During brief network delays, FFmpeg may again receive incomplete MP3 frames, and a short dropout can follow.

**The reply ends.** The final chunk of generated audio may be partial, which makes the end of generation the third typical moment for an audible click. All three cases have one cause: MP3 data streamed in real-time chunks occasionally reaches FFmpeg as frames that it cannot decode.

**Next turn or exit.** The user can repeat the cycle with another question. The script supports continuous conversation with context retention. Pressing Ctrl+C exits the assistant.